What task was being performed, rather than who was performing it, decided how each session was labeled. A person's job title played no part in the classification scheme; the kind of work did. This is how the 20-category taxonomy operated in Anthropic's study "How people are using Claude Cowork," which examined sessions from May 11 to 31, 2026. Anthropic noted the point when describing the granularity of its taxonomy as one of the study's limitations.